**Built, explained, or mapped out: three kinds of outcome in Anthropic's Managed Agents workshop**

The session description for "Ship your first Managed Agent", a workshop on Anthropic's Managed Agents platform, named several topics and treated them in different ways. Some were hands-on work, one was an idea to understand, and others were presented as next steps.

| Kind of outcome | What it covered |
|---|---|
| Built by attendees | A working incident-investigator agent, written in six functions |
| Understood by attendees | A mental model of the Managed Agents server-side loop |
| Mapped out for later | A roadmap to production features such as subagents, vaults and memory |

The first row was the exercise itself. Within six functions, participants defined three things (an Agent, an Environment and a Session), streamed events, and connected custom tools. The stated aim was that each person would walk out with a running agent.

The second and third rows were the other two takeaways that the description promised. The server-side loop was something attendees were meant to be able to reason about by the end. Subagents, vaults and memory were listed under the roadmap to production features, whereas event streaming and custom tools were listed as parts of the six-function build.

Anthropic's Gagan Bhat was the speaker. The workshop took place in San Francisco, USA, between 11:00AM and 11:45AM on May 7, 2026, as part of Code w/ Claude 2026 San Francisco, the developer conference run by Anthropic.